Create Skill and Create Version are the only operations that use `POST` in the Skills API on Claude Platform. Their paths tell them apart. Create Skill goes to the bare collection, with no ID anywhere in the path. Create Version names an existing skill through `{id}` and adds a version to it.

```
POST /v1/skills                  (Create Skill)
POST /v1/skills/{id}/versions    (Create Version)
```